**`dangerouslyDisableSandbox: true` on rewritten commands**

`dangerouslyDisableSandbox: true` is what an approver, meaning a permission hook or an SDK host, can add when it rewrites a command while approving it in Claude Code. It matters because of a change in Claude Code 2.1.326 (November 16, 2026): a command rewritten during approval was made to stay in the sandbox if the original command had been checked as sandboxed.